`--init-only` tells the Claude Code CLI to run hooks and then quit. Two kinds of hooks execute, Setup hooks and `SessionStart` hooks, after which Claude Code exits without starting a conversation. The command consists of the flag alone:

```bash
claude --init-only
```

It is a separate flag from `--init`, which runs Setup hooks with the `init` matcher before a print-mode session.